Dan Powell, Head of Platform at Tourplan, was quoted in Anthropic's December 14, 2026 announcement of Auto, the model router for Claude Enterprise. He said: "From a rollout perspective, the new model router takes away a decision we'd otherwise have to train every user on. Staff get the right model for the job without having to think about it."